**Where to respond to a Claude Enterprise domain claim**

To decide the fate of your data after your company claims its email domain (the Claude Enterprise process that closes personal accounts on that domain), look at the top of Claude on the web or in Claude Desktop. You can find the notice while in your personal account. If you are already a member of the organization, it appears there too. The control to click is "See options," inside a banner headed "Choose what happens to your personal data."